Excluding a single repository from an organization-wide grant in a Claude Tag Bundle has two consequences. You must name the repositories you're keeping, which counts as adding them and is impossible for organizations with restricted changes. The new list also omits anything Claude's GitHub App reaches later. This applies when a wildcard like `acme-labs/*`, the `owner/*` form, covers the repository in the beta Claude Tag API for Claude Enterprise organizations.